**Code review: an agent step that assumes a thinking block (Claude API, Python SDK)**

The change under review calls Claude Opus 5.6 with adaptive thinking, the mode where Claude chooses on each request whether to reason. It then reads the answer by position:

```python
response = client.messages.create(
    model="claude-opus-5-6",
    max_tokens=16000,
    thinking={"type": "adaptive"},
    messages=[{"role": "user", "content": prompt}],
)
print(response.content[1].text)
```

**Comment 1: the request is fine.** Keep `thinking={"type": "adaptive"}`. Stating it explicitly means the call also works if we move between a model that thinks by default and one that thinks only on request.

**Comment 2: the index is a bug.** Position 1 presumes that a thinking block sits at position 0. Claude considers the complexity of the input and whether reasoning would help, and a factual question can produce no thinking block. In one default-effort test, a capital-city question consumed 0–6 thinking tokens, against 90–163 for a pricing problem with two options.

**Comment 3: an earlier step predicts nothing.** Each request starts the decision from scratch. In our tool loop Claude might think before its first call, after any tool result, or never.

**Comment 4: raising effort would not rescue the index.** Effort, the main control over thinking, changes frequency and depth. No level guarantees a thinking block.

**Requested change:** select blocks by type.

```python
client = anthropic.Anthropic()

response = client.messages.create(
    model="claude-opus-5-6",
    max_tokens=16000,
    thinking={"type": "adaptive"},
    messages=[{"role": "user", "content": prompt}],
)

for block in response.content:
    if block.type == "text":
        print(block.text)
```